**We deploy across several clouds. Does the maturity of thinking titles vary, say stable on the Claude API and beta elsewhere? And does any platform expose them outside Messages?**

Neither varies. Thinking titles, the short lines that describe Claude's current work while it reasons, are in beta on every platform that offers them: the Claude API, Amazon Bedrock (including its `bedrock-runtime` endpoint), Claude Platform on AWS, Claude Models on Google Cloud in its Anthropic managed and Google managed forms, and Microsoft Foundry.

On each of these, the Messages API is the only API that supports titles; Managed Agents doesn't. What differs is model coverage. The `bedrock-runtime` endpoint has its own model list, and Claude 4.6 and earlier models there might reject the `thinking-display-titles-2026-12-01` header with a 400 error.